The internal-investigation skill in Anthropic's employment-legal plugin (claude-for-legal repository) instructs Claude to check `## Matter workspaces` in the practice-level CLAUDE.md. When `Enabled` is `✗`, which is the default for in-house users, Claude is to use practice-level context and the matter machinery stays invisible. When workspaces are enabled but no matter is active, Claude is to ask which matter the work is for and invite the user either to say `practice-level` or to run:

```
/employment-legal:matter-workspace switch <slug>
```